Picture a terminal tool printing a Claude API answer about C programming word by word. Halfway through, a different model takes over after a refusal. The tool keeps printing and removes nothing, because the new model picks up from the words already sent. Only a final stop reason of `refusal` would make the tool discard the text. The feature that produces this seamless continuation is server-side fallback, a beta that retries refused requests on another model within one API call.